A parish historian named Tom had been treating an AI chat assistant like a library catalogue. He typed a question, got a polished paragraph, and copied it into his newsletter. Then a reader pointed out that one sentence described an event that never happened, even though it read as smoothly as everything around it. Tom wanted to know how a tool could write so well and still be wrong.

Claude Academy's lesson on Next Token Prediction gives him the right comparison: generative AI is much closer to an extremely sophisticated autocomplete than to a search engine. It produces text by predicting which words tend to come next. That one property is the source of the fluent prose Tom liked and also of hallucination, meaning invented content. He gets both from the same process, so a smooth sentence tells him nothing about whether it is true.